The memo template of `fto-triage`, the freedom-to-operate (FTO) triage skill in the ip-legal plugin of Anthropic's claude-for-legal repository, carries the title "FTO Triage — First Pass (NOT AN OPINION)". Above the title sits a work-product header taken from the `## Outputs` section of `~/.claude/plugins/config/claude-for-legal/ip-legal/CLAUDE.md`. The document is marked privileged if the user's role is lawyer. Users whose role is non-lawyer go through a separate non-lawyer gate.

```markdown
[WORK-PRODUCT HEADER]

# FTO Triage — First Pass (NOT AN OPINION)
```